**What drives amounts, thresholds and the `/tax-prep` offer in a Zoho Books close**

Every amount in a month-end close, the thresholds, and the decision on whether Step 9 offers `/tax-prep` all depend on the business's country, currency and fiscal year start. The rule for this is kept in `shared/currency-and-locale.md` in Anthropic's small-business plugin. When those three values are missing from the business context and the ledger is Zoho Books, the plugin's month-end-prep skill instructs Claude to fetch them as the close begins by calling `get_organization`.